**Does my model ID qualify for the browser and computer toolsets?**

*I figured only Opus models could drive a browser. Can I use `claude-haiku-5-5` or a Sonnet?*

Yes, `claude-haiku-5-5` is supported, and so are three Sonnet models. The browser and computer toolsets in Anthropic's Python and TypeScript SDKs are in beta and support these models:

- Fable: `claude-fable-5-2`, `claude-fable-5-1`, `claude-fable-5`
- Mythos: `claude-mythos-5-2`, `claude-mythos-5-1`, `claude-mythos-5`
- Opus: `claude-opus-5-6`, `claude-opus-5-5`, `claude-opus-5`, `claude-opus-4-8`
- Sonnet: `claude-sonnet-5-6`, `claude-sonnet-5-5`, `claude-sonnet-5`
- Haiku: `claude-haiku-5-5`

That is fourteen models across five families. The only version 4 model among them is `claude-opus-4-8`.